Each time a customer of an event-planning marketplace asks for a venue shortlist, the app starts a new agent run on Claude Managed Agents. The marketplace charges a flat fee per shortlist, so its developer has to know the most that any single run can cost. The only guard so far is a spend limit on the whole workspace.

Session budgets are the Claude Managed Agents feature for this need. A session budget puts a hard dollar cap on one session, which bounds the cost of one shortlist. The feature is documented at platform.claude.com/docs/en/managed-agents/budgets. When setting the amount, the developer writes it in cents: "500" is $5.

The workspace spend limit stays in place. It is the backstop behind the platform's cost levers, while the session budget works at the level of the individual session.